An online language tutor runs on Claude Sonnet 5.5 through the Claude API and has two bugs that rewrite conversation history. One re-renders the system prompt, so every lesson is affected at turn 2. The other trims old content and strikes about a tenth of lessons around turn 30. The developer wants to tackle the second because it looks more dramatic in the logs.

The first bug should go first. Under preserved thinking, a `thinking` block stays valid only while the system prompt, tools and messages sent before it are unchanged, and one edit invalidates every thinking block after the edit point. A conversation that breaks early therefore loses more blocks than one that breaks late. Measured in turns of reasoning lost, a cause hitting all conversations at turn 2 outranks one hitting a tenth of them at turn 30.